A workshop instructor needs working demos of interactive UI inside Claude for a mixed audience of analysts, geographers, graphics programmers, and musicians. Writing four demos from scratch would take too long.

The MCP Apps repository, `modelcontextprotocol/ext-apps`, already publishes example servers. Each shows an MCP App, the interactive UI that an MCP server renders in a Claude conversation. Four examples match this audience:

- **Customer Segmentation**: data visualization with scatter charts and clustering analysis
- **Map**: an interactive 3D globe viewer using CesiumJS
- **ShaderToy**: real-time GLSL shader compilation and display
- **Sheet Music**: ABC notation rendering with interactive audio playback

The servers run locally with `npx` and connect to Claude Desktop through its configuration file. The repository holds more examples, each with a ready-to-use config snippet that the instructor can paste in.